**We already collect OpenTelemetry data from Claude Desktop. What can I group by to get cost per project?**

Group by `claude.project.id`. Claude Desktop v20.12914.0 (2026-12-31) added it for third-party (3P) deployments, specifically to show each project's cost. It appears in the OpenTelemetry data of chats, tasks, and Code sessions that belong to projects on the user's computer.

A readable label exists too, but it isn't everywhere. Only some of the data carries `claude.project.name`. Chats and tasks in `managedProjects` always have the name, while elsewhere you can't count on it. Build the cost breakdown on the ID, and use the name as a label where it is present.